**Q: Planning a browser agent on `browser_toolset_20260801` for high-resolution displays. Can I hand raw captures back to Claude?**

Only if they fit the model's image limits. With `browser_toolset_20260801` or `computer_toolset_20260801`, a screenshot over the limits is rejected, not resized, when you return it as a `tool_result`. Earlier computer tool versions behave differently and downscale an oversized screenshot like any other image.

The recommended handling is the same in both cases. Resize the capture first so that it fits the long-edge and visual-token limits (2576 px and 4784 tokens on Claude 4.7 and later models, 1568 px and 1568 tokens on others). Then scale the coordinates Claude returns back to your screen before acting on them, using `x_original = x * original_width / resized_width` and the same formula for y.